Request bodies and hook output go through files on disk once the self-hosted Agent Proxy in Claude Code runs with a request hook, the executable that blocks or answers requests. Plan the space as the hook's body limit multiplied by `SELF_HOSTED_AGENT_PROXY_HOOK_MAX_PROCESSES`, with extra for what the hook outputs, and choose a trusted disk. The files live in the proxy's temporary folder, which defaults to `/tmp` and is set by `TMPDIR`.